**Q: To continue a subagent in Claude Code, you pass `resume` to the Agent tool, don't you?**

That stopped working in Claude Code 2.1.77, when the Agent tool dropped its `resume` parameter. The replacement is `SendMessage`, addressed to the ID of the agent that was spawned earlier:

```
SendMessage({to: agentId})
```

The same release also changed what happens when the target agent has already stopped. `SendMessage` used to return an error in that case. Since 2.1.77 it automatically resumes the stopped agent in the background, so a message can be sent to a previously spawned agent even after it has stopped.